# Reply to a request for a speed estimate on a Claude API feature

Hi Dana,

You asked how many seconds we will save on the contract-drafting feature if we cut its prompt in half. I can't give you a number before we measure. For any Claude API latency change, the known expectation is a direction only. The seconds depend on which model we call, our workload, traffic load, the time of day and the network.

The direction I can describe. Each input token that isn't served from the cache adds to time to first token (TTFT), and it does so on every call that sends it. If our users cared about how soon text begins to appear, the cut would help them. Our feature shows nothing until the draft is finished, so the wait that counts is the whole task. Most of that time usually goes to writing output, which means the smaller prompt will mostly lower the bill.

Since nobody has fixed an order and our profile doesn't set one, I propose starting with the request and display settings: caching, streaming and thinking display. They aim at the wait, or the part of it that people see, without changing what the model can do. They still go through our eval.

You may also come across general advice on a Claude documentation page that points a different way from a latency method we are using. When that happens I will flag the disagreement, and our eval on our own workload will decide which one we follow.

Best,
Ravi